Salesforce and Gong appear in Anthropic's sales examples of Claude at work, CourtListener and Everlaw in the legal ones, and Amplitude and Google BigQuery in a weekly metrics report. Google Calendar, Slack, Gmail and Google Drive also feature, and documents, spreadsheets and slides are produced in Microsoft Word, Microsoft Excel and Microsoft PowerPoint. All of these tools turn up in the sample tasks on the Claude product overview page, where the tasks are displayed as running on "Opus High."